How many thinking blocks went unread because a Claude API conversation moved to a model that cannot read them? The preserved-thinking probe answers without inflating its count of prefix breaks, giving a per-turn figure as `model_drops=N` and a per-conversation figure as `model_drop_turns`. To find where the model changed, read the output of `prefix_diff.py`, which reports a changed `model` field not as a MISMATCH but as `model_switch=A->B`.